A single label covering both "no answer" and "negative answer" is a grader defect in an eval of a Claude API application. "No answer" means the model failed to produce a usable response, and "negative answer" means it asserted that nothing was there. With the two merged, the score cannot separate a working system from a dead one: a runner that errors on every input gets exactly the result of a system that inspected each input with care and found nothing.